Priya leads a small team planning a language-tutoring product. Students will join live lessons from browsers, phones and a desktop app, and she wants to know which of those targets have guidance before she assigns work.

The Zoom plugin for Claude, kept in `partner-built/zoom-plugin` of the anthropics/knowledge-work-plugins repository, includes a skill named `build-zoom-video-sdk-app`. It is a reference for Zoom Video SDK, Zoom's toolkit for fully custom video sessions rather than actual Zoom meetings. The skill links platform guides for nine targets: Web, React Native, Flutter, Android, iOS, macOS, Unity, Linux and Windows.

Each guide sits in its own folder beside the skill, for example `web/SKILL.md`, `flutter/SKILL.md`, `ios/SKILL.md` and `windows/SKILL.md`. Priya can give the browser developer the web guide, hand the mobile developers a native or cross-platform guide, and use the macOS or Windows guide for the desktop client.